**Enterprise managed settings in Claude Code 2.0.68**

Enterprise managed settings gained support in Claude Code, Anthropic's agentic coding tool, with version 2.0.68. The changelog entry attaches a condition to the feature, telling customers how it is turned on: "Contact your Anthropic account team to enable this feature." Enabling it therefore goes through the customer's account team at Anthropic.